**Q: To switch Claude off in one Slack channel by API, do I have to resend the instructions, model and everything else?**

You don't. With the Claude Tag API (beta, Claude Enterprise plans), POST to the channel's path and include only the settings you want to change. Here `CHANNEL_ID` is the `slch_` ID returned when the channel was set up:

```bash
curl -X POST \
  "https://api.anthropic.com/v1/organizations/claude_tag/slack_channels/$CHANNEL_ID" \
  -H "content-type: application/json" \
  -H "x-api-key: $ANTHROPIC_API_KEY" \
  -H "anthropic-version: 2026-10-21" \
  -H "anthropic-beta: experimental-claude-tag-2026-10-21" \
  -d '{"settings": {"enabled": false}}'
```

One exception matters: in a channel shared across Enterprise Grid workspaces, use other controls to keep Claude out.